After moving to Claude Models on Google Cloud (Anthropic managed), a weather-briefing app needs to port two old reporting jobs. One counted tokens with `GET /v1/organizations/usage_report/messages`; the other fetched dollars from `GET /v1/organizations/cost_report`.

The token job survives, because this platform offers the legacy usage report. The dollar job needs a new endpoint, since there is no legacy cost report here. Its replacement is `GET /v1/organizations/analytics/cost`, part of usage and cost analytics (beta) alongside `/v1/organizations/analytics/usage`. With curl, both analytics endpoints need this header:

```
anthropic-beta: analytics-usage-cost-2026-08-24
```

All three endpoints are called through the platform's organization-level base URL with Google Cloud credentials; Admin API keys don't work. The caller needs their permissions, and `roles/claude.admin` is the only predefined role that grants them. Analytics queries start on or after 2026-01-01 and within the last 456 days.